The Claude Security GitHub Action runs with `sudo`, so Anthropic's rule is to pin it to a release's full commit and never to a branch. The plugin's page gives the latest commit, which goes after the `@` in each workflow. Nothing warns users when a newer release appears. In the line below, `{commit}` stands for that full commit.

```yaml
uses: anthropics/claude-plugins-official/plugins/claude-security@{commit}
```